The identifier `workspace_restricted_developer` is how Claude Platform's Admin API spells the Workspace Limited Developer role. A member with this role cannot download or delete files on the Files page of the Claude Console. For Claude Managed Agents, the Console also stops them from opening or starting sessions, opening memory stores, and managing deployments. All of these blocks belong to the Console interface and do not apply to the API.